**Strict variable types in tres-report-create**

The `tres-report-create` skill of the TRES Finance plugin for Claude Code states that GraphQL variable types on report triggers are strict. `outputFormat` is `ReportOutputFormat`, the `timestamp_*` variables are `DateTime`, and list filters are `[String]`. A wrong type yields HTTP 400 and no report. The login history export shows the `outputFormat` declaration in use:

```graphql
query($exportFormat: String!, $exportName: String!, $outputFormat: ReportOutputFormat) {
  loginHistoryExport(exportFormat: $exportFormat, exportName: $exportName, outputFormat: $outputFormat) {
    success
    reportId
  }
}
```